Drafting is one of the four capabilities that Legora, a legal work platform powered by Claude, names on the Claude Marketplace. According to Legora's listing, the capability generates first drafts of two kinds of document, agreements and memos. The listing adds that these drafts reflect the conventions of the user's own firm.